A detail can be present in what your server saved from a tool call and still be absent from what the model read. This gap can appear on self-hosted Claude Managed Agents when a Model Context Protocol (MCP) server, which exposes tools for another system, sends back lengthy output. Storage goes up to 8 MiB, while reading might stop short of the full content. The behavior behind the mismatch is the shortening of long results.